One Claude sits beneath three different workspaces, so choosing among them is a choice of workspace. A person with a quick question reaches for Chat, someone who needs a finished document or analysis reaches for Claude Cowork, and an engineer working on software reaches for Claude Code. All three are available in the Claude desktop app, and Anthropic's deployment guide treats helping people pick the right one as part of deploying Cowork well.